The `offline_access` scope hands token renewal to the `ant` CLI for developers who log in from a terminal to a self-hosted Claude Managed Agents server. An administrator adds it to `login_scopes` in the issuer entry, the identity provider's block under `auth.issuers`:

```yaml
login_scopes: [openid, cma-server.access, offline_access]
```

When the list leaves this scope out, a developer whose token has expired runs `cma-server-admin login` again.